**Checking whether a subagent's compaction setting was accepted**

You gave a Claude Code subagent an earlier compaction threshold through the `autoCompactWindow` frontmatter field (v2.1.296 or later), and you suspect the value was ignored. The debug log answers that question. In your shell, run:

```bash
claude --debug
```

Next, search the debug log for `invalid autoCompactWindow`. When fixing the value, use a plain integer such as `200000`, and keep it at `100000` or above.